An analyst covering education start-ups wants to separate what a company already offers from what it plans. For a marking and reporting platform used by UK teachers, she asks where the team said it was heading.

Dolly's CTO, Owen Morgan, named the direction in Anthropic's case study of Dolly: “Next, we’re focusing on personalized learning at scale.”

Two plans sat under that heading. The team envisioned Claude in Amazon Bedrock helping generate fully personalized assignments based on each student's ability, prior knowledge and engagement patterns. It was also developing support for inquiry-based learning, with AI scaffolding, or providing supporting structure for, open-ended questions and practical tasks aligned with proven educational frameworks.

The analyst files both under plans: the personalized assignments were a vision, and the inquiry-based support was in development when Morgan spoke.